**A ten-minute job, called from Claude's code**

*With programmatic tool calling on the Claude Messages API, Claude's code called my `run_tests` tool, and the suite takes ten minutes. I can't mark it running. What now?*

Reply before the work ends. Claude's code waits about 4 minutes for the result of a tool call it made, and that result must be final because these calls can't be async. Within that time, send a final result saying that the work continues:

```json
{ "type": "tool_result", "tool_use_id": "toolu_01", "content": "Job 12 is still in progress. Its output isn't ready yet." }
```

Claude then gets the output from a later tool call. If you'd prefer that this tool be async, set its `allowed_callers` field to `["direct"]` or omit the field, so Claude calls it directly.